Each month an accountant at a consulting firm charges Claude costs back to departments. She joins a spreadsheet of team rosters by hand, and people who switch teams mid-month throw it off.

If departments map to RBAC (role-based access control) groups, the `rbac_group_ids[]` filter of the Claude API's legacy cost report handles the timing. A row matches when the user belonged to any listed group on the UTC day the usage occurred. The filter accepts tagged group IDs (`rbac_group_...`) or bare group UUIDs:

```
GET /v1/organizations/analytics/cost_report?starting_at=2026-03-01T00:00:00Z&rbac_group_ids[]=<rbac_group_... ID or UUID>
```

Usage with no group attribution never matches, so it stays out of any department's figure. The endpoint is for Claude Enterprise organizations with a `read:analytics` API key, and new integrations should choose `GET /v1/organizations/analytics/cost`.